**Four mistaken beliefs about customer-held buckets in Enterprise Frontier Safeguards**

Platforms that serve customers under Enterprise Frontier Safeguards (EFS) can let a customer hold the storage bucket, and optionally a key. The claims below are wrong, and each correction follows.

**"Any customer is a candidate for their own bucket and key."** Two needs call for the arrangement. One is a customer who must keep safety data inside their own cloud account. The other is a customer who must be able to revoke their key.

**"The platform always controls revocation."** Control follows possession. Whoever holds a key can revoke it, and the revocation covers the traffic that uses that key. When the customer holds the key, that power is the customer's.

**"We can try the customer's bucket and remove the destination later."** A platform loses the ability to delete the storage destination as soon as a workspace has used the bucket. The customer should go in planning to keep the bucket and any key, and to leave Anthropic's access to both in place.

**"Without a Safety Case, the customer learns nothing about our prompts."** Safety Cases are what the customer's team reviews, and they show part of the platform's text, but they aren't the only route to it. Holding the bucket while also sending requests might let a customer infer text that the platform inserts into those requests, whether or not a Safety Case results. The system prompt, tool definitions, and tool results all fall under this warning, and a platform should put no secrets in them. Where the prompts have to be kept from a customer, the platform should hold the bucket itself.